**Q: First-time founder here, about to send my deck out to a bunch of investors through DocSend. My cofounder says Claude can tell us who's actually interested and help with follow-ups. Is that right?**

Your cofounder is right, provided you connect Dropbox DocSend to Claude using the DocSend connector from the Claude marketplace. Its listing describes four fundraising uses: sharing pitch decks and fundraising materials, tracking investor engagement, identifying interested investors, and preparing personalized follow-ups. Those steps fit together in sequence. After the deck goes out, you can ask Claude how investors are engaging with it, have it point out which ones show interest, and then have it prepare follow-ups tailored to each of them. All of this is done through natural-language requests.